**Q: To highlight the loudest person in a Zoom Video SDK for Web session, can I just take the first item from `active-speaker`?**

Yes, that works, because the array is sorted by volume with the loudest speaker first. `active-speaker` fires when the active speakers change, and its payload is an array of objects rather than a single object. Each entry has a numeric `userId` and a `displayName` string. No volume figure appears in the entries; the ranking is expressed by their order. The events reference in the partner-built Zoom plugin for Claude shows the shape:

```typescript
client.on('active-speaker', (payload: {
  userId: number;
  displayName: string;
}[]) => {});
```